**Q: What are the size and scope limits on what sec-default remembers?**

The README for Claude Code's sec-default mod, which remembers the model's calls so a person's mod can't run them before they are allowed, counts these among its known limits. Calls older than the newest 256 are not covered. Neither is what an input holds past its first 10,000 values, nor what a held child was sent ahead of its newest 65,536 characters. A reload of the plugin forgets what it remembered. The model's text and thinking are not calls, so they fall outside the check. Finally, the rules asked are the session's, not a subagent's own.